A customer support agent pulls ticket text through an in-house tool and reads help-center articles by link. Its developer worries that a link planted in a ticket could be used to send data somewhere it should not go.

Claude Platform's web fetch tool, which retrieves webpages and PDFs, has four mitigations for data exfiltration. The strongest step is to disable the tool entirely. Short of that, the `max_uses` parameter limits how many fetches happen in a turn, and `allowed_domains` restricts fetching to known safe domains. The `url_sources` parameter can stop client-side tool results from counting as a source of fetchable URLs.

For this agent, `allowed_domains` could hold only the help-center domain, while `url_sources` keeps links in ticket-tool output from qualifying. `max_uses` is not offered in the Managed Agents toolset, and a turn resumed through Resumable Messages (beta) can exceed it.